**Q: Our IT volunteer is away until next week. Do I need our email domain verified in Claude before I invite staff and announce the AI policy?**

No. Send the invitations and the policy note today, and let the domain work follow whenever IT is ready. On Claude Team and Enterprise plans, verification is a small job: the person who manages your website domain adds a single DNS record. Allow up to two days afterward for the domain to show as verified. Verifying the domain, together with turning on Restrict organization creation, is what stops new personal Claude accounts on work addresses. One prerequisite is separate: staff with email on another domain need it added to your allowed domains first.